To work with a state's academic standards, Claude needs access to them. In Claude for Teachers, which serves verified educators in US K-12 schools and districts, Claude receives standards for every one of the 50 states, together with curriculum context and the prerequisite skills underlying each set of standards. The feature that delivers this information is the Learning Commons connector, and it is included in the offering.